`ZoomSDKShareRendererDelegate` is the class built in Step 1 of the Windows screen share capture example in the partner-built Zoom plugin, found in Anthropic's knowledge-work-plugins repository. It is a renderer delegate, the app's own class that the Zoom Meeting SDK calls back. It derives from `ZOOMSDK::IZoomSDKRendererDelegate` and overrides three methods, shown here without its other members:

```cpp
class ZoomSDKShareRendererDelegate : public ZOOMSDK::IZoomSDKRendererDelegate {
public:
    virtual void onRawDataFrameReceived(ZOOMSDK::YUVRawDataI420* data) override;
    virtual void onRawDataStatusChanged(
        ZOOMSDK::RawDataStatus status
    ) override;
    virtual void onRendererBeDestroyed() override;
};
```